# Glossary: units of concurrency on self-hosted Claude Managed Agents

These terms come up when you size a self-hosted Claude Managed Agents server. Each entry names the setting that governs it.

**Workflow run.** With dynamic workflows, an agent can start a run, and the run starts agents of its own. By default, one session can keep 10 runs open (`workflows.max_open_runs`), and each run can start 1000 agents in total (`workflows.max_agents_per_run`).

**Workflow agent.** An agent that belongs to a workflow run. The defaults allow 64 of them at once in one run (`workflows.max_live_threads_per_run`) and 128 at once across all of a session's runs (`workflows.max_live_threads`). Workflow agents are not counted against the subagent limit.

**Subagent thread.** The thread that a session holds for a subagent. `limits.max_live_subagent_threads` (`CMA_LIMITS__MAX_LIVE_SUBAGENT_THREADS`) caps how many a session holds at once. Its default is `25`, and it accepts values from `1` to `4000`. An idle thread still occupies its place, because only archiving or terminating it ends the count. A session at the cap can't get another subagent.

**Turn slot.** Room on a server to run one turn. When `store.backend` is `postgres`, `scheduler.max_concurrent_turns` sets how many turns one server runs at once, `128` by default.

**Subagent turn slot.** An extra slot that a `postgres` server keeps for subagent turns alone. The server adds a quarter of `scheduler.max_concurrent_turns`, and never fewer than `4`. A default server therefore runs 128 turns plus 32 subagent turns.

**Workflow agent limit on `postgres`.** A further limit, separate from the slots above, that applies to workflow agents. It has the same size as `scheduler.max_concurrent_turns`.